The `Read` header line in the floor layout contract of Anthropic's claude-for-manufacturing plugin records how well the floor plan drawing was read. It is required and takes one of three values: `clean`, `partial` or `poor`. A `poor` read is never saved. In the contract's worked example for the Fairview site, the line looks like this:

```
- **Read:** clean
```